An `@` directory reference in Claude Code, such as `@src/components`, supplies the listing of files in that directory. The contents of those files are not included. This suits questions about layout:

```text
What's the structure of @src/components?
```

It differs from an `@` reference to a single file, which does bring in the file's content when it fits the size limits.